**`requestId` and `retry=true` in the Snowflake SQL API v2**

`requestId` (a UUID) and `retry` are query parameters on `POST /api/v2/statements` that provide idempotency, which POSTs lack by default. The first attempt carries `requestId` alone, and any retry carries the same `requestId` together with `retry=true`. Snowflake dedupes against the request ID for 24 hours, per the snowflake-api skill reference in Anthropic's claude-tag-plugins repository.

```
POST /api/v2/statements?requestId=...
POST /api/v2/statements?requestId=...&retry=true
```